**Diagnosing a 400 when listing skill versions**

An HTTP 400 from the Claude API's beta List Skill Versions endpoint can have more than one cause, so the status alone does not identify it. The response body narrows it down: a client reads the field `error.details.error_code`. For this endpoint the listed values are `organization_on_hold` and `claude_code_key_creator_not_member`. Error handling should still cover the general HTTP errors, since every method may return those as well.